**Q: I'd like to try running Claude Managed Agents on our own infrastructure, but the documentation just tells me about access. How do I get in?**

Access to self-hosted Claude Managed Agents is by request, and the request goes to your Anthropic account team. Before you contact them, check whether you already qualify: access can belong to a Claude Console organization that you are a member of. If one of your organizations has it, sign in to the Claude Console at https://platform.claude.com, switch to that organization, and reload the self-hosted documentation page you were trying to read. If none of your organizations has access yet, ask the account team to arrange it.